**Steps in the adversity planning workflow of Anthropic's Bio-Research plugin?**

The Adversity Response Planning skill runs in four phases. Phase 1, Anticipate Failure Modes, has the researcher list and rate likely adversity scenarios. Phase 2, Upgrade Opportunities, asks how the high-likelihood or high-impact failures could be fixed in a way that improves the project. Phase 3, The Ensemble View, treats the project as a family of possible paths that share core elements. Phase 4, Historical Examples, presents two cases, one on PROTAC discovery and one on a steroid receptor study.